**When a test case has no single right answer**

Many outputs of a Claude-powered app, such as summaries, have no one correct text to match. An eval case can still carry something for its grader to use. A judge comparing two candidates needs the baseline's response, and a judge scoring one output might need criteria specific to that case. Only a programmatic check, like an exact match, needs the literal target. All three kinds of material go in the same place, the `expected` field, which most cases hold alongside their input.